**Q: `server/discover` probe over stdio: where does my protocol version go? Is there a header for it?**

There is no header. The MCP stdio transport in specification 2026-07-28 has no header layer, and request metadata travels inline in the JSON-RPC message body. When your client sends `server/discover` to learn whether a server is modern or legacy, set the client's preferred modern protocol version in the request's `_meta`, which is where the `io.modelcontextprotocol/*` fields live. Modern versions are the ones that use per-request metadata instead of an `initialize` handshake. If the server is modern but doesn't support the version you chose, it can answer with `UnsupportedProtocolVersionError`, and you then pick a version from its `supported` list.